**Upgrading an SDK when code reads the old Files list fields**

Suppose your Python code reads `has_more` and `last_id` from typed file lists that come from `client.beta.files`. Those fields belong to the beta-era response shape of the Files API, and the namespace's types follow that shape only in Anthropic SDK releases before the namespace changed: before 1.2.0 in Python, before 0.122.0 in TypeScript, and likewise in other languages. Remain on one of those earlier releases until the code no longer relies on the types. The shapes they describe are the ones returned by `files-api-2025-04-14`.